At an investment committee meeting, a member points to a single sales forecast and asks two things: how the company gets from today's number to that one, and what happens if things go worse or better than planned. The analyst had prepared neither answer.

The report template in the initiating-coverage skill, from Anthropic's anthropics/financial-services repository, includes both in the Financial Projections part of its Growth Outlook (pages 20-22). The first is a Revenue Build-up, a visual showing how revenue grows from the current level to the projected one. The second is a Scenario Analysis, presented as a table or chart, with Bear, Base and Bull case projections: a pessimistic, a central and an optimistic outcome.

Following the template, the analyst would show the build-up for the member's first question and the three cases for the second.